For reactions there are two tools, `addPostReaction` and `addPostCommentReaction`, and for creator comments there is `addCreatorComment`. Campaign columns come in CRM, deck and research variants through `addCampaignCrmColumn`, `addCampaignDeckColumn` and `addCampaignResearchColumn`. The Claude marketplace shows these names in the tool list of Hive, its plugin for managing projects, tasks, approvals, resources and customer work in Hive.